Which subjects a bar candidate is tested on depends on two things: the exam (NextGen Bar Exam, traditional Uniform Bar Exam, or a state-specific exam) and the jurisdiction. For that reason, Anthropic's law-student plugin in the claude-for-legal repository instructs Claude not to write a single practice question while either detail is missing from the student's practice profile, and to put the question to the student first. This mandatory check is the exam-type gate of the `bar-prep-questions` skill.